**Organization-level limits on web tools in a session**

A Claude Managed Agents (beta) session may keep running while every `web_search` or `web_fetch` call hands the agent an error result. That happens when an administrator has switched the tool off. Similarly, a URL or search result that the tool's own domain lists permit can be excluded, because it also has to satisfy the organization's domain restrictions. Both controls reach into sessions from the Claude Console, where administrators set them on the **Capabilities** page at https://platform.claude.com/settings/capabilities.